A supervising analyst must approve a workbook of past results before anyone starts forecasting. The profit figure on one sheet differs from the profit figure on another, and he asks whether that should stop the approval.

It fails the verification checklist that closes Step 1 (historical extraction) of Task 2, Financial Modeling, in the initiating-coverage skill from Anthropic's anthropics/financial-services repository. The checklist has five items:

- All 3 financial statements are extracted for 3-5 years.
- Numbers reconcile across statements, and net income ties.
- Key metrics are calculated correctly.
- The Excel file is saved and can be opened.
- Data sources are documented with 10-K dates and page numbers.

His mismatch breaks the second item, since the cash flow sheet's operating activities start from net income. The checklist comes before the skill declares the foundation for the projection model complete and proceeds to Step 2.